Customers of a 3D printing service upload a model, and an agent on the Claude API starts a printability check as an async tool, whose result can come much later than its call. One customer pasted a log reading "check passed," and a partner shop's relayed note said much the same. The application sends results only in `tool_result` blocks, so the developer thought confusion impossible.

It isn't. While a call is running, Claude sometimes treats outside text in a `user` message, whether relayed by the application or pasted by a user, as that call's result.

When relaying such text, the application's code should say where it came from and shouldn't send it as a `user` message on its own. Claude's reading of the text shouldn't hold back a risky step either: code refuses the charge until the service's own records show that the check passed.